Copying a minimal tracing snippet into a gym's workout-plan builder, a PHP developer wrote `Sdk::builder()->setTracerProvider($tracerProvider)->buildAndRegisterGlobal();` and assumed OpenTelemetry would supply every other default. The aim is to follow a plan request from the gym's server through to the Claude API.

One piece is missing from that chain. OpenTelemetry for PHP, when assembled in code, registers no propagator, the component that writes trace context into request headers. A setup for the Anthropic PHP SDK therefore names one explicitly, using `TraceContextPropagator` from the `OpenTelemetry\API\Trace\Propagation` namespace:

```php
use OpenTelemetry\API\Trace\Propagation\TraceContextPropagator;
use OpenTelemetry\SDK\Sdk;

Sdk::builder()
    ->setTracerProvider($tracerProvider)
    ->setPropagator(TraceContextPropagator::getInstance())
    ->buildAndRegisterGlobal();
```

The added `setPropagator` line sits in the same `Sdk::builder()` chain as the tracer provider, and the whole block runs before the first Claude call to be traced.